**One review job, three ways to start it**

Jonas keeps three copies of the same review script: one on a nightly timer, one for new pull requests, and one that his deploy pipeline calls. They keep drifting apart.

A single Claude Code cloud scheduled task can replace all three, since one task can hold several triggers. The feature is in research preview on Pro, Max, Ultra, Team, and Enterprise plans. In the **Trigger** row of the **New scheduled task** dialog, he chooses how the task starts:

- **Schedule:** a preset frequency for a recurring run.
- **GitHub event:** a repository, the event to react to, and optional filters.
- **API:** an HTTP POST to the task's own endpoint with a bearer token.

To combine them, Jonas picks the first trigger and clicks **+** at the end of the row for each additional one.